**`401` `authentication_error` from a Workload Identity Federation exchange**

A `401` `authentication_error` with the message `Authentication failed` is the opaque response to a failed Workload Identity Federation exchange, the step where a workload such as a Kubernetes pod trades its identity token for a Claude API access token. The response does not explain the failure. The deny reason appears in the Claude Console, on the authentication history page at `platform.claude.com/keys/workload-identity?tab=history`.